A theater chain's developer has a lobby-office dashboard that shows the company's Claude add-ons, and now wants a button on it that removes retired ones. The organization is on Claude Enterprise, and the dashboard calls the Plugins API with an Enterprise Admin API key, the key type these endpoints require. That key was created with only the `read:plugins` scope.

Scopes are the permissions attached to the key. `GET` endpoints, such as `GET /v1/organizations/plugins`, accept `read:plugins`. `POST` and `DELETE` endpoints, such as `DELETE /v1/organizations/plugins/{plugin_id}`, accept `write:plugins`. A key can hold either scope or both, so a dashboard that lists and deletes is served by a key with both. This mapping is not exclusive: some endpoints accept other scopes too, and two other scopes also allow reads. Marketplace validation, for example, is covered by `read:plugins` even though it uses `POST`.